Adding a comment from Claude to a wealth management record in Nevis uses one of two tools, depending on where the comment goes: `nevis_create_note_comment` for a note and `nevis_create_task_comment` for a task. Editing a comment falls to `nevis_update_comment`, and removing one falls to `nevis_delete_comment`. Together these four are the comment tools of the Nevis MCP connector listed in the Claude marketplace.